**Q: I read that Claude Sonnet 5 equals Opus 4.8 across the board and just costs less. Is that what Anthropic claimed?**

Not quite. Anthropic said that the performance of Claude Sonnet 5 is close to that of Claude Opus 4.8, at a lower price. The lower price is part of the claim, but "close to" is weaker than "equal everywhere."

The idea of a match probably comes from a chart in Anthropic's changelog announcement. That chart plotted agentic search pass rate by cost, and it showed Sonnet 5 matching Opus 4.8 in some cases. Two limits apply to that result: it concerns agentic search specifically, and it holds in some cases rather than in all of them.